**How to prepare a consumer for Security posture events in the Compliance API**

Attestation changes on the Security posture page reach the Activity Feed as `org_security_control_attestation_updated` activities. These steps prepare code that reads them.

1. **Arrange access.** Enable the Compliance API and obtain a Compliance Access Key covering the organization. One of two scopes is needed: `read:org_audit` or `read:compliance_activities`.

2. **Note where coverage starts.** The feed never backfills. Anything changed before it began recording these activities for the organization, or during a period when the Compliance API was off, stays missing. On rare occasions any other change can be missing too.

3. **Parse tolerantly.** Forward unfamiliar values of `control`, `action`, or any other field as they arrive. Skip fields you do not expect, and handle an absent key exactly as you handle `null`.

4. **Label the timestamp correctly.** For a change made by a person, `created_at` is when the change happened. For an automatic one, it is when the change was recorded, possibly later.

5. **Leave out columns the feed cannot fill.** Activities contain no comment text and no indicator that a comment exists; a comment edit shows up as an ordinary same-value save. They also omit the kind of control, whether automatic, manual, or information-only.

6. **Avoid unsupported alerts.** Turning the Security posture page off or on is not recorded each time, so do not depend on a detection rule to catch it.

7. **Get current state elsewhere.** Use the Security posture results endpoint for current results, and allow for it to omit a control that appears in an activity.